A media group linked a second organization, used for internal video-caption drafts, to its Verification Portal profile. That organization handles no protected health information (PHI), yet it lacks access to Enterprise Frontier Safeguards (EFS), the beta offering on Claude Platform.

Accepting the terms grants EFS only to organizations that don't process PHI, and that confirmation is made in the portal. The admin opens the portal's **Enterprise Frontier Safeguards** page, clicks **Change** at the end of it, and answers the PHI question. If **Change** or the question never appears, the account team is the contact.

A caution applies to companies with both a Business Associate Agreement (BAA) and Legacy Zero Data Retention: they should read the BAA guidance for EFS first. Their current organization might already hold PHI, so they shouldn't answer **No** for it.